**Q: A coworker mentioned a hardware-store comparison for designing Claude skills. What's that about?**

That's the Home Depot analogy in Anthropic's "The Complete Guide to Building Skills for Claude." It separates two ways of approaching a skill. You might walk into the store with a problem, "I need to fix a kitchen cabinet," and an employee points you to the right tools. That corresponds to a problem-first skill. Or you might pick out a new drill and ask how to use it for your specific job, which corresponds to a tool-first skill.

The guide says most skills lean one direction. Knowing which framing fits your use case helps you choose among the five skill patterns it describes, such as sequential workflow orchestration or iterative refinement.